`sandbox.warmPoolSize` sets the size of the warm pool in the `cma-sandboxes` Helm chart, which runs one Claude Managed Agents (beta) sandbox per session on Kubernetes. The warm pool is a set of pods kept ready for new sessions, and the setting defaults to two. Google Kubernetes Engine (GKE) is the exception: the chart doesn't keep these ready pods there.